A museum's audio-guide scripts live as text files on a server in the building, and the developer wants Claude to correct exhibit names in them. She looks for a place to upload the folder so that Claude can edit it and finds none.

The text editor tool on Claude Platform fits this job, and it is a client-side tool: it runs in her own environment. She declares it in a Messages API request, Claude issues commands such as `view` or `str_replace`, and her application carries them out on the museum's files and returns the outcome in a `tool_result` block.

As for data handling, requests to `/v1/messages` with the `text_editor` tool are eligible for HIPAA readiness. They are also eligible for zero data retention, with one exception to note: restrictions apply to the group of models designated Covered Models.